**The fetch of Anthropic's Cost Optimization page failed halfway through my Claude API cost analysis. Fill in the per-model numbers from memory?**

Don't. Per-model figures change with each model release, so the ones used to size a cost lever should come from a freshly fetched copy of the Cost Optimization page. You then apply them to your workload's spend components, whether those were measured or estimated. If the page couldn't be fetched, carry the affected ceiling (the most that lever could save) as a relative bucket, for example "largest", "medium" or "small". The lever can still be placed on the ranked shortlist that way, without a specific figure resting on a remembered number that may be out of date.